An invoice-parsing tool uploads sample PDFs during testing and everything works. After deployment with the live key, the same code can't reach those PDFs.

The two keys run in different workspaces. On Claude Platform, a workspace separates environments or projects, and every Claude API request runs in exactly one of them and can reach only that workspace's resources. Organization-level requests, such as Admin API requests, are the exception. The Developer API key's type and scope decide which workspace applies. The developer can upload the files in the live workspace, or use a key scoped to the organization and send a workspace ID header on each request to choose.

On Claude Models on Google Cloud (Anthropic managed) and Claude Platform on AWS, these key types don't apply. There the request itself names the workspace: in the base URL on Google Cloud, and in the `anthropic-workspace-id` header on AWS.